**Code review: tool input tracker, TypeScript Agent SDK**

This change follows tool calls through the Claude Agent SDK's partial message stream:

```typescript
import { query } from "@anthropic-ai/claude-agent-sdk";

let currentTool: string | null = null;
let toolInput = "";

for await (const message of query({
  prompt: "Read the README.md file",
  options: { includePartialMessages: true, allowedTools: ["Read", "Bash"] }
})) {
  if (message.type !== "stream_event") continue;
  const event = message.event;

  if (event.type === "content_block_start") {
    if (event.content_block.type === "tool_use") {
      currentTool = event.content_block.name;
      toolInput = "";
    }
  } else if (event.type === "content_block_delta") {
    if (event.delta.type === "input_json_delta") {
      toolInput += event.delta.partial_json;
    }
  } else if (event.type === "content_block_stop") {
    if (currentTool) {
      console.log(`${currentTool}: ${toolInput}`);
      currentTool = null;
    }
  }
}
```

**Approved: the normal path.** The `tool_use` start event records the name and resets the buffer, every `input_json_delta` adds its `partial_json` fragment, and `content_block_stop` uses the result only when a tool is current before clearing it.

**Change requested: cut-off streams.** When a stream breaks mid-message, the open block still gets `content_block_stop` unless it is a tool call. In that case `currentTool` stays set here. The message's `message_stop` does arrive before the turn ends (Claude Code v2.1.290 onward), so handle it and regard the buffered input as incomplete:

```typescript
  } else if (event.type === "message_stop") {
    if (currentTool) {
      console.log(`${currentTool}: input incomplete`);
      currentTool = null;
    }
  }
```

**Avoid `message_delta` for this cleanup.** It shows up when you interrupt the turn, but a dropped connection or a fallback to a non-streaming request can leave it out, so the code shouldn't wait for it on a cut message.

**Check the dependency.** The new branch relies on the bundled Claude Code being v2.1.290 or later, which holds from v0.3.290 of the TypeScript SDK. A Python port would need v0.2.164 or later.